A workflow step that supplies both federation inputs, such as `anthropic_federation_rule_id`, and a static credential authenticates with the static credential and does not use federation. To get a short-lived token through Workload Identity Federation, leave out both `anthropic_api_key` and `claude_code_oauth_token`. This precedence rule applies to the Claude Code Base Action (`anthropics/claude-code-base-action`), which runs Claude Code in GitHub Actions.